You have returned a stock record to Claude Opus 5.6 as a tool result and want to read what it made of the numbers before its next call. On the Messages API, that reasoning can sit at the very start of the next response, in a thinking block. It is readable when the request asks for summarized thinking, written in Python as follows:

```python
thinking={"type": "adaptive", "display": "summarized"}
```

Inspect the thinking blocks each time a response comes back in the loop. The feature behind these mid-loop blocks is interleaved thinking.